Git for Windows lets a hook written for Bash keep working in Claude Desktop on 3P on Windows devices. Install it on each device in its default location, `C:\Program Files\Git`. Then remove `"shell": "powershell"` from the hook if it's set, and quit and reopen Claude Desktop. This applies to hooks in a plugin and in Claude Code managed settings. A hook that fails or times out lets the tool call go ahead; adding `"onFailure": "block"` to the hook stops the call instead.